`This tool call was stopped before it finished. Its outcome is unknown.` is the closing text of a `failed` result that ends an async tool call early on the Claude Messages API. (An async call is one first answered with `status: "running"`.) Two parts come before it in `content`: first whatever identifies the work, such as the job ID, and second any output that hasn't been sent yet.

```json
{
  "type": "tool_result",
  "tool_use_id": "toolu_01",
  "content": "Job 12: FAILED test_checkout. This tool call was stopped before it finished. Its outcome is unknown.",
  "status": "failed"
}
```